**HIPAA-ready Claude: plan availability**

The HIPAA-ready version of Claude is an Anthropic offering for organizations that choose to process protected health information (PHI) through Claude. It is available only on Enterprise plans, and both kinds of Enterprise plan qualify: self-serve and sales-assisted. Team plans can't enable HIPAA, and neither can the individual plans, which are Free, Pro, Max, and Ultra.